**The ingress rule for `storage.googleapis.com` in an EFS setup**

An ingress rule to `storage.googleapis.com` is what a VPC Service Controls perimeter needs for customer-owned storage on Google Cloud in Enterprise Frontier Safeguards (EFS), a beta feature that can keep a workspace's Sealed Safety Data in your own bucket. The rule has to admit Anthropic's accounts, and it has to admit them from any source. Check two other controls during the same review: neither IP filtering nor an IAM deny policy may reach Anthropic's accounts.